**Reference card: Claude in Amazon Bedrock regions outside Asia Pacific**

The table covers the Messages API on the `bedrock-mantle` endpoint and marks where Claude Managed Agents also runs. *Global* means dynamic routing across all available regions, and all 27 Messages API regions offer it. *US* and *EU* are inference profiles, which route among regions of one geography. *In-region only* means direct single-region routing with no inference profile.

| Region | Beyond Global | Managed Agents |
| --- | --- | --- |
| `us-east-1` N. Virginia | US, In-region only | Yes |
| `us-east-2` Ohio | US, In-region only | Yes |
| `us-west-1` N. California | US | No |
| `us-west-2` Oregon | US, In-region only | Yes |
| `ca-central-1` Canada (Central) | US | Yes |
| `ca-west-1` Calgary | None | No |
| `sa-east-1` São Paulo | None | Yes |
| `eu-central-1` Frankfurt | EU | Yes |
| `eu-central-2` Zurich | EU | No |
| `eu-north-1` Stockholm | EU, In-region only | Yes |
| `eu-south-1` Milan | EU | No |
| `eu-south-2` Spain | EU | No |
| `eu-west-1` Ireland | EU, In-region only | Yes |
| `eu-west-2` London | EU | Yes |
| `eu-west-3` Paris | EU | No |
| `af-south-1` Cape Town | None | No |
| `il-central-1` Tel Aviv | None | No |
| `me-central-1` UAE | None | No |

Five of the seven In-region only regions appear above, and Tokyo (`ap-northeast-1`) and Melbourne (`ap-southeast-4`) complete the set. Managed Agents also runs in five Asia Pacific regions: `ap-northeast-1`, `ap-northeast-2`, `ap-south-1`, `ap-southeast-1` and `ap-southeast-2`.